`{"type": "enabled", "budget_tokens": N}` is the older form of the `thinking` parameter for extended thinking, built around a token budget. Claude Sonnet 5.5 does not accept it. Requests to that model use adaptive thinking, in which the model decides how much to think, together with an effort level in `output_config`. These are the two styles as Anthropic Python SDK arguments:

```python
# Older form, not accepted on claude-sonnet-5-5:
# thinking={"type": "enabled", "budget_tokens": N}

# Form for claude-sonnet-5-5:
thinking={"type": "adaptive"},
output_config={"effort": "high"},
```